**Q: I'm reviewing a Messages API app that uses web fetch, and I'm worried about data leaking out. Is removing the tool my only choice?**

Disabling Claude's web fetch tool entirely is one of four mitigations for data exfiltration. The other three are parameters that narrow what the tool can do:

* `allowed_domains` restricts fetches to domains you know are safe.
* `max_uses` limits how many fetches can happen in a turn.
* `url_sources` can stop client-side tool results from counting as a source of fetchable URLs.

One exception affects the fetch limit. With Resumable Messages, which are in beta, a turn that you resume with a resumption token can exceed `max_uses`. If your app resumes turns, don't rely on that parameter alone.